**The four Phase 3 CSV files of earnings-preview-single**

`prices.csv`, `peer-eps.csv`, `peer-market-caps.csv` and `consensus-eps.csv` are the files in `/tmp/earnings-preview/` that hold competitor data for the S&P Global plugin's `earnings-preview-single` skill (anthropics/financial-services). Claude is instructed to append raw results to the matching file immediately after each tool call returns. Their header rows, in the same order, are:

```
ticker,date,close,source
ticker,period,diluted_eps,source
ticker,market_cap,retrieval_date,source
ticker,period,consensus_mean_eps,num_estimates,source
```